Priya maintains an internal tool for her web team and wants a small panel inside Claude Code where she can type a pull request title and hit Enter to save it. A Claude Code mod can draw that panel, and the element she needs is `Input`. Mods build their interface from elements such as text, buttons and fields, which the `ui.render` handler gets from `$.ui.resolve(e)`. `Input` is the text field: by default it holds a single line, and pressing Enter runs its `onSubmit` callback.

```javascript
const noop = () => {}

Input({
  key: 'title',
  label: 'Title',
  placeholder: 'Type a title and press Enter',
  value: '',
  submitLabel: 'save',
  onSubmit: noop,
})
```

Here `noop` only stands in for real code. Priya replaces it with her own function, which does the saving once she presses Enter.